To find out whether legacy zero data retention (Legacy ZDR) applies to your organization's use of the Claude API, read your contract terms or ask Anthropic. A different question arises when data sits in a feature that ZDR doesn't cover and you want to discuss having it deleted. In both situations, the person to reach at Anthropic is your account representative.